**How do I get content recorded in my Claude API spans in PHP?**

*So I've been poking at OpenTelemetry with the Anthropic PHP SDK, and I'd like the spans to record content as well. I tried putting `contentMode` directly in the `openTelemetry` array. Is that the right spot?*

It belongs one level deeper. The content mode sits inside a `traces` array, which in turn sits inside the client's `openTelemetry` option. To record content, set `'traces' => ['contentMode' => 'content']`:

```php
use Anthropic\Client;

$client = new Client(
    openTelemetry: ['tracerProvider' => $tracerProvider, 'traces' => ['contentMode' => 'content']],
);
```

That constructor call does two jobs. The `tracerProvider` key makes the client use the specific provider in `$tracerProvider`, and the nested `contentMode` value `'content'` makes it record content in its spans.